**Checkable claims instead of vague scales**

"Rate helpfulness 1-5" gives a judge a scale with nothing specific to verify. "The response does not fabricate API parameters" gives it a statement to check against the output, as does "the response cites at least one source from the context". Evals for Claude-powered applications use the second kind of wording for their criteria. A list of such claims forms the rubric, and it serves both single-output scoring and two-candidate comparison.